Step 1 of Task 3 (Valuation Analysis) in the initiating-coverage skill, from Anthropic's anthropics/financial-services repository, extracts data from the financial model built in Task 2. It pulls five years of projections for 2025E-2029E: revenue, EBITDA, EBIT, tax rate, depreciation and amortization (D&A), capital expenditure (CapEx) and change in net working capital (NWC). It also takes current total debt, cash and equivalents, net debt (debt minus cash) and diluted shares outstanding, plus the revenue CAGR (compound annual growth rate) and terminal margin for the bull, base and bear cases.